**An MCP server answers `401` to the Claude Office add-in**

The Claude for M365 add-in can attempt a connection to an MCP server with no user sign-in involved. If the server rejects that attempt with status `401`, the connector fails. A user on Amazon Bedrock, Google Cloud Vertex AI, Microsoft Foundry, or an LLM gateway who selects the + button in the chat pane and then Connectors will read that the server "refused the credentials it was sent (HTTP 401)".